**Why an old exported key can override a login**

A stale `ANTHROPIC_API_KEY` left in the environment takes precedence over a profile stored by the ant CLI, and it does so with no message at all. When the competing credential is `ANTHROPIC_AUTH_TOKEN` instead, the key still takes precedence, but the SDK logs a warning. To see which source was actually chosen, run `ant auth status`. For this reason skill.md, the setup guide for the knowledge-wiki quickstart in anthropics/claude-quickstarts, tells users not to export a key alongside a profile.